**Get Connector Usage: the undercount warning of November 20, 2026**

Get Connector Usage, part of the Claude Enterprise Analytics API, could report lower values for `individual_auth_distinct_user_count` and `managed_auth_distinct_user_count`, the November 20, 2026 release notes warned. Some users of chats reached by that day's session counting change could be left out. The notes added that other counts from the connector, skill, and plugin usage endpoints could be higher or lower. A fix reported on November 23, 2026 restored most of those users for most organizations, in data for November 19, 2026 (UTC) and later.